Over three weeks, a community theater director has talked about the spring production with the set designer, the treasurer and two actors, all while wearing his recording device. He now has to write a plan for the board, and he can't remember who raised which point.

The listing for Areta, a plugin in the Claude marketplace, describes three uses for a person who connects it to Claude: recalling what was said, connecting ideas across conversations, and turning past discussions into useful drafts and next steps. Areta builds memories from conversations captured with a wearable. With Areta connected, the director could ask what the treasurer said about the budget, then look at how that relates to the designer's ideas from a separate conversation, and finally have those discussions turned into a draft for the board and a set of next steps.